**Kotlin LSP plugin for Claude: the developer's identity has been checked by Anthropic, correct? And where is it categorized?**

Correct. The Claude marketplace lists Kotlin LSP with the developer tier Verified. The marketplace explains the tier this way: "Verified plugins come from developers whose identity Anthropic has verified." The label is therefore a statement about who the developer is. As for categories, Kotlin LSP appears under two: Engineering and Code. The plugin itself provides real-time Kotlin code intelligence for Claude through kotlin-language-server, including instant diagnostics, go-to-definition, find references, and type info.